**Q: I re-imported my export to recover attachments skipped for low disk space, and now I have duplicate chats. I'll just remove the first import to clean up, since it only has the broken copies. Safe?**

No. In Claude Desktop on third-party (3P), keep both imports under **Import history** in **Settings > Import & export**.

Clicking **Remove** next to the first import deletes every session that it brought, not only the copies that lack files. Clicking **Remove** next to the newer import deletes the copies that have the attached files, which undoes the recovery. The duplicates are expected: the second import adds a second copy of each session that was missing its files, and the first copy stays.